Which product lines and which parts of the world bring in this company's sales? A sector specialist checking a draft report wants both answers in tables. Task 5 (Report Assembly) of the initiating-coverage skill, in the equity-research plugin of Anthropic's anthropics/financial-services repository, has Claude pull two breakdowns from the `Revenue Model` tab of `[Company]_Financial_Model_[Date].xlsx`, using its XLSX skill for Excel files. Table 3, Revenue by Product, has 20-30 rows covering each product category, and its section typically starts around row 5. Table 4, Revenue by Geography, has 15-20 rows covering each region, and its section typically starts around row 40. Those positions are typical locations and may differ. Both tables show the product name or region, historical years, projected years, % of Total and YoY (year-over-year) Growth.